If a ticket asks you to manage a service account in a Claude Platform organization, the documentation you need also handles federation rules and federation issuers. These three object kinds are treated as one subject, with their management explained at `https://platform.claude.com/docs/en/manage-claude/wif-admin-api.md`. The name for that subject on Claude Platform is WIF administration.